A developer at a travel agency has built a trip-planning agent on a self-hosted Claude Managed Agents server. Asked about this month's museum opening hours, the agent can neither look anything up nor open a page, although nobody on the team remembers disabling web access.

Nobody had to disable it. Claude Managed Agents offers two web tools: `web_search`, which lets an agent search the web, and `web_fetch`, which lets it read pages. Both work through the server's inference provider. On a self-hosted server, both are off by default, so an agent has neither until an operator turns them on. After checking that the inference provider supports the tools, the developer adds this to the server's settings file and applies the change:

```yaml
web_tools:
  enabled: true
```